**Where VS Code permission rules for Claude come from**

A permission rule kept in a user, project, or local settings file, or in an organization's managed settings, is picked up by the Claude Code VS Code extension, because it looks in the same locations as the Claude Code CLI. To create a new rule, for instance one that makes Claude ask before using a tool, you have two routes. You can edit `~/.claude/settings.json` by hand, or you can stay in the chat panel, type `/` in the prompt box, and choose **Permissions**.